**Arithmetic exercise: caching a 250,000-token prefix on Claude Fable 5.2**

An engineer's evals on Claude Opus 5.6, the starting point for most workloads, still fell short at higher effort. That is the case for moving to Claude Fable 5.2 (`claude-fable-5-2`), the current Fable and Anthropic's most capable model open to all customers, built for demanding reasoning and long-horizon agentic work. Each request on the Claude API begins with the same 250,000 tokens, or 0.25 million tokens (MTok).

| Operation on the prefix | Rate per MTok | Cost |
|---|---|---|
| Plain input | $8 | $2.00 |
| 5-minute cache write | $10 | $2.50 |
| 1-hour cache write | $16 | $4.00 |
| Cache read (0.025x) | $0.20 | $0.05 |
| Batch input | $4 | $1.00 |

Ten uncached requests spend $20.00 on the prefix. One 5-minute write plus nine cache reads costs $2.50 + $0.45 = $2.95, and one 1-hour write plus nine reads costs $4.45. Output is billed separately at $40/MTok, or $20/MTok in batch.

The previous Fable is more expensive. Claude Fable 5.1 (`claude-fable-5-1`) charges $10 input and $50 output per MTok, the same as Claude Fable 5, and $5/$25 in batch, so ten uncached prefixes cost $25.00. Its cache reads are $0.25/MTok, also 0.025x and a quarter of Claude Fable 5's rate, which makes one read of this prefix $0.0625. The same read on Claude Fable 5, at $1/MTok, is $0.25. Cache read prices differ by model, so an estimate must use the rate of the model being called. Claude Fable 5.1 can still be selected by id, though `claude-fable-5-2` is preferred for new work.